Owners of a Claude for Government organization can lose access to the admin portal when directory groups begin to drive roles and they aren't in a group mapped to **Owner**. The safeguard is to start with a group containing every Owner and map it to **Owner** as the first group-to-role mapping. Making someone a Primary Owner works differently: no group can be mapped to that role, and it has to be granted on the Users page.